**Cautious newcomer:** One thread in my multiagent session is waiting for a custom tool's output, and another has paused on the spend cap. Should I top up the budget before replying, and which state will the session show?

**Answer:** You can reply right away. In Claude Managed Agents (session budgets are in beta), a pending ask outranks the cap. With one thread on `requires_action` and another paused at `budget_reached`, the session-level report is `requires_action`.

That request still needs its answer. Sending it, here as `user.custom_tool_result`, is a settle event: one that wraps up work already in progress, which the budget doesn't block. The result is recorded without a new model request. To resume the work the budget paused, change or remove the budget.